Meeting every criterion is not enough for a passing verdict in the Claude Cookbook evaluator-optimizer example (December 2024): the reviewer must also have nothing left to suggest. The reviewer is told to judge the code, not to solve the task itself, and to check correctness, time complexity, and style and best practices. These rules are written in the Python string `evaluator_prompt`, whose condition for passing is this line:

```text
Only output "PASS" if all criteria are met and you have no further suggestions for improvements.
```